Before pitching a big corporate buyer, Sofia, founder of an event-ticketing startup, wants one practical task that shows her what to fix and what to prepare for the buyer's reviewers.

The Launch stage chapter of Anthropic's Founder's Playbook for building an AI-native startup includes a security exercise for that purpose. It has two steps. First, the founder runs a Claude Code security and compliance scan against the specific frameworks the target market requires. Second, the founder feeds the output to Claude and asks for two things: a prioritized security remediation sequence, meaning the fixes in order, and a list of the documentation and controls needed to satisfy a compliance review from a prospective enterprise buyer.

Sofia would leave the exercise with both deliverables. The playbook advises doing a systematic security and compliance review before production scale arrives, not after.